**Which Claude models let another model pick up a refused turn with Resumable Messages, and what header do I need?**

Refusal handling with Resumable Messages on the Claude API is in beta, and its beta header is `resumption-2026-10-08`. These models are supported:

- claude-fable-5-2, claude-fable-5-1 and claude-fable-5
- claude-mythos-5-2, claude-mythos-5-1 and claude-mythos-5
- claude-opus-5-6, claude-opus-5-5, claude-opus-5 and claude-opus-4-8
- claude-sonnet-5-6, claude-sonnet-5-5 and claude-sonnet-5
- claude-haiku-5-5

Notice that claude-opus-4-8 is the one supported model with a version 4 name, and claude-haiku-5-5 is the one Haiku model. Being on this list covers support for the feature. The model that you retry on must also be one that a fallback credit retry allows.